**I'm new to this and a little nervous. If I run /modernize from the Code Modernization plugin, I assume it goes straight to rewriting my code. Is that what happens?**

No, the rewriting comes later. Code Modernization, a plugin in the Claude marketplace for modernizing legacy codebases, gives you four things after you run `/modernize`: an assessment, an interactive map, the business rules mined from the code, and a plan. You are the one who approves that plan. The upgrade, rewrite or rebuild is the step that follows your approval, so you see the assessment, the map, the mined rules and the plan first.